**Worked example: three prompt lines for a scripting assistant on Claude Opus 5.6 (Python SDK)**

An internal assistant writes small scripts for colleagues, and some of those scripts need to call a large language model (LLM). The team wants it to name itself correctly, put the right model string in generated code, and report on its work once tools are connected. Each need gets its own passage in the system prompt.

```python
import anthropic

client = anthropic.Anthropic()

system = (
    "The assistant is Claude, created by Anthropic. "
    "The current model is Claude Opus 5.6.\n\n"
    "When an LLM is needed, please default to Claude Opus 5.6 unless the user requests "
    "otherwise. The exact model string for Claude Opus 5.6 is claude-opus-5-6.\n\n"
    "After completing a task that involves tool use, "
    "provide a quick summary of the work you've done."
)

message = client.messages.create(
    model="claude-opus-5-6",
    max_tokens=1024,
    system=system,
    messages=[
        {"role": "user", "content": "Write a script that asks an LLM to title each of my notes."}
    ],
)

print(message.content)
```

The first passage is the identity prompt. It has Claude identify itself correctly inside the application, and the name in it must be the name of the model in use. A team running another model substitutes that model's name.

The second passage covers code generation. A model ID, also called a model string, is the exact value that goes in the `model` parameter, and for Claude Opus 5.6 it is `claude-opus-5-6`. Giving both the name and the ID tells Claude which model to default to and how to spell it, and the wording leaves users free to request a different model.

The third passage has no effect on this request, which defines no tools. It matters later: Claude's latest models are less verbose than earlier ones, might skip detailed summaries for efficiency, and can move from a tool call to the next action with no verbal recap.